**MCP App side panel availability**

The side panel, which shows an MCP App beside the Claude conversation, isn't available in every organization or conversation. Where there is no side panel, a fullscreen request that comes from a click or key press in the app opens the app full screen, provided Claude offers that mode. MCP Apps are interactive interfaces that appear within Claude's conversational flow.